**Q: A coworker told me the agents in the PR Review Toolkit plugin all do the same general review, just six times over for redundancy. Is that how it works?**

No. In the PR Review Toolkit plugin from the Claude plugin marketplace, each of the six agents concentrates on a single aspect of code quality. The six aspects are comment accuracy, test coverage, error handling, type design, code guidelines and simplification opportunities. An agent assigned to test coverage therefore looks for missing tests, while the one assigned to error handling looks at how the code deals with failures. A pull request is covered from six separate angles because the agents have different specialties.